A pet supply wholesaler generated its request parser from a week of sample traffic, so every label it had seen became a closed list and anything else raised an error. The parser sits in an AI security server, the HTTPS service that Inference hooks (available only to Claude Enterprise organizations) call for an allow or deny verdict.

Closed lists are the wrong shape here, because new values can appear. Three rules apply:

- **Unrecognized content block `type`:** the server must not reject the request over it. Only `type` is guaranteed on such a block, although a policy may inspect whatever other fields are present.
- **Unrecognized `source.application`:** this is an open string naming the Claude product, and the server must not reject a value it hasn't seen.
- **Unrecognized `source.client`:** treat it as `null`.

```python
KNOWN_CLIENTS = {"mobile", "desktop", "web", "cli", "ide"}

client = frame["source"].get("client")
if client not in KNOWN_CLIENTS:
    client = None
```